The gap-surfacer skill in Anthropic's regulatory-legal plugin (claude-for-legal repository) supplies an attorney brief to a non-lawyer who wants to close a compliance gap or certify compliance but has not yet consulted an attorney. The brief has six parts. It opens with the gap itself: the requirement, its source and what the policy diff found. It then covers what the proposed resolution does and does not cover, any residual gap or ambiguity, open questions and what's unresolved, what could go wrong, and what to ask the attorney.